**Trying to draw a diagram of CMEK for our team. Where does the key actually sit, and what does Claude hold?**

Draw two boxes. With customer-managed encryption keys (CMEK), the key itself lives in your key management service (KMS). Claude holds a record that points to that key, and Anthropic keeps no copy of the key. Each box has its own delete action, and the two have different effects. Deleting the key in your KMS leaves Anthropic unable to recover the data it protects. Deleting the record is done with **Delete encryption key** in the Claude Console, is allowed only while no workspace (archived ones included) uses the key, and can't be undone.